Analytics summaries and users reports in the Anthropic TypeScript SDK gained metrics for Claude Tag on 2026-11-10, when version 1.8.0 was released, and the Slack channel settings for Claude Tag picked up a new setting called `reply_mode` in that version. The endpoints for Claude Tag, which are for Claude Enterprise organizations, had shipped earlier, on 2026-10-23, in version 1.3.0.